**Q: I'm new to this. My team uses Claude Models on Google Cloud, the Google managed option. Can I give the model a new system instruction halfway through a conversation, and does the model choice matter?**

Yes to both. The feature is called mid-conversation system messages. In the Messages API, you add a message whose `role` is `"system"` to the `messages` array at the spot where the instruction becomes relevant.

On Claude Models on Google Cloud (Google managed), it works with these thirteen models:

- **Fable:** Claude Fable 5.2, Claude Fable 5.1, Claude Fable 5
- **Mythos:** Claude Mythos 5.2, Claude Mythos 5.1, Claude Mythos 5
- **Opus:** Claude Opus 5.6, Claude Opus 5.5, Claude Opus 5, Claude Opus 4.8
- **Sonnet:** Claude Sonnet 5.6, Claude Sonnet 5.5
- **Haiku:** Claude Haiku 5.5